**`drop_block` versus stripping thinking after client-side compaction**

`drop_block` is a request setting for the Claude API's preserved-thinking check, which ties each thinking block to its earlier conversation on models such as Claude Fable 5.2. With it, blocks that fail the check are dropped. For client-side compaction that retains turns, sending `drop_block` has the same effect as stripping thinking from those turns yourself: both lose the same reasoning. The strip is explicit, while `drop_block` is one field. A compaction rewrite is not automatically required. Running the current scheme with `drop_block` in an eval runner's configuration measures what the scheme costs, and the resulting decision should be recorded.